# Forum thread: "I found a Python tool runner example, but I write Go"

**Question.** A colleague sent me this Python snippet for a Claude agent. What is it doing, and what do I look for in the Go SDK?

```python
import json
import anthropic
from anthropic import beta_tool

client = anthropic.Anthropic()

@beta_tool
def list_calendar_events(date: str) -> str:
    """List all calendar events on a given date.

    Args:
        date: Date in YYYY-MM-DD format.
    """
    return json.dumps(
        {"events": [{"title": "Existing meeting", "start": "14:00", "end": "15:00"}]}
    )

final_message = client.beta.messages.tool_runner(
    model="claude-opus-5-6",
    max_tokens=1024,
    tools=[list_calendar_events],
    messages=[{"role": "user", "content": "What do I have on March 30, 2026?"}],
).until_done()
```

**Accepted answer.** The snippet uses the tool runner, the SDK feature that repeats the request-and-run-tools cycle until Claude is finished. Two things are worth noticing.

First, there is no dict with `name`, `description` and `input_schema`. The tool is a normal function. The `@beta_tool` decorator turns it into a runnable tool and works out the input schema from its signature, so the function itself goes into `tools`.

Second, the method hangs off the `beta` namespace, not `client.messages`. After `.until_done()`, `final_message` holds the last message, and you read the reply from its `content` blocks of type `"text"`.

In Go, the entry point is `client.Beta.Messages.NewToolRunner()`. Watch the `New` prefix, since C# looks similar but has none: `client.Beta.Messages.ToolRunner()`.

**Follow-up from another reader.** What about the rest?

**Reply.** TypeScript uses `client.beta.messages.toolRunner()`. Java chains method calls, as in `client.beta().messages().toolRunner()`. PHP uses arrows: `$client->beta->messages->toolRunner()`. Each spelling passes through the beta namespace, and only Python's `tool_runner` has an underscore.